An engineering manager at a wealth management firm keeps postponing her team's first AI agent trial because she wants the technology polished before anyone on the business side sees it. So far nobody outside her team is backing the project.

Anthropic's financial services guide to building autonomous AI agents points her toward people first. In the pilot phase of its roadmap, under the heading "Build your coalition," it advises partnering with 2-3 senior users who will champion the project. The guide's reasoning is that "their feedback and credibility matter more than perfect technology."

Following that advice, she would find two or three senior people who will use the agent, collect their feedback during the pilot, and rely on their credibility to support the project.